To make the main point of a chart stand out, a contrasting color goes on the key data point or trend while less important reference data is turned grey. Color is meant to carry meaning instead of serving as decoration, and it should come from one consistent palette that is friendly to colorblind readers. Claude receives these instructions from create-viz, a skill in Anthropic's Data Analyst plugin, published in the knowledge-work-plugins repository on GitHub.